# Design Note: A Pickle-Backed Vector Store for Schema Retrieval

**Problem.** In a Text to SQL system built on Claude, pasting the full schema into every prompt stops being practical once the database is large and complex. The Claude Cookbook guide "Text to SQL with Claude" (September 23, 2024) turns to Retrieval Augmented Generation (RAG), which fetches the schema details most relevant to each user question. Its supporting component is a simple Python class named `VectorDB`.

**Embedding provider.** Text is converted to vectors by VoyageAI. The class creates `voyageai.Client(api_key=os.getenv("VOYAGE_API_KEY"))` and passes `model="voyage-2"` for both stored texts and incoming questions.

**Ingestion.** `load_data` expects items with a `"text"` key, which is embedded, and a `"metadata"` key, which is stored alongside. Texts go out in slices of 128:

```python
self.client.embed(texts[batch : batch + 128], model="voyage-2").embeddings
```

The whole step is guarded by `if not self.embeddings`, so a populated store ignores further calls.

**Query cache.** Question embeddings are remembered in a dict, and each new entry triggers a save:

```python
if query not in self.query_cache:
    self.query_cache[query] = self.client.embed([query], model="voyage-2").embeddings[0]
    self.save_db()
```

Asking the same question twice costs one embedding request.

**Persistence.** All state lives in one pickle file, with `db_path="./data/vector_db.pkl"` as the default. The cache is serialized to JSON before it is pickled:

```python
pickle.dump(
    {
        "embeddings": self.embeddings,
        "metadata": self.metadata,
        "query_cache": json.dumps(self.query_cache),
    },
    file,
)
```

At construction the class reads that file if it is there. Otherwise it begins with `[], [], {}` for embeddings, metadata and cache.